Section 8.4 of protocols drafted with the clinical-trial-protocol skill from anthropics/healthcare lists seven examples of unanticipated problems, which are unexpected, research-related events suggesting greater risk than previously known. They are a cluster of similar adverse events suggesting increased risk, a single occurrence of serious injury that was not anticipated, a protocol deviation that increases risk to participants, a breach of confidentiality, loss of study drug or device, a participant complaint about research conduct that raises safety concerns, and an error in the informed consent process affecting participant rights or welfare.